**Worktree isolation checks on commands in Claude Code**

The worktree isolation checks apply to Claude Code sessions that are isolated in a worktree, and they can refuse a Bash, PowerShell, or Monitor command that Claude runs. A refusal contains `is isolated in the worktree <path>, but` and then states the reason, for example that git was pointed at the main checkout. The wording uses the term "shared checkout" wherever it means the main checkout.

```text
This session is isolated in the worktree /path/to/worktree, but this command runs git outside it
```